**Questions and answers: Claude Code variables that depend on a condition**

**Where does `CLAUDE_CODE_REMOTE_SESSION_ID` get its value?**
Claude Code sets it automatically in cloud sessions, where it holds the current session's ID. It is a variable to read, and its purpose is building a link back to the session transcript.

**What does `CLAUDE_CODE_SCRIPT_CAPS` need alongside it?**
It limits per-session invocations of specific scripts when `CLAUDE_CODE_SUBPROCESS_ENV_SCRUB` is set. The value is a JSON object that maps substrings of the command text to integer call limits. With `{"deploy.sh": 2}`, `deploy.sh` may be called twice at most.

**Can a command slip past a script cap?**
Shell expansion does not evade it: `./scripts/deploy.sh $(evil)` contains the substring and is counted. Runtime fan-out by way of `xargs` or `find -exec` is not detected, so the cap serves as defense in depth.

**Why might `CLAUDE_CODE_RETRY_WATCHDOG_USAGE_LIMIT_RECHECK_MS` cause no checks?**
The variable sets the minimum number of milliseconds between checks of whether a usage limit was already lifted while a request waits for the reset. If a check finds the limit gone, the request is sent at once. All of these must hold:

- Claude Code is v2.1.305 or later.
- `CLAUDE_CODE_RETRY_WATCHDOG` is set.
- The limit is a claude.ai subscription's session or weekly limit, and usage credits aren't in use.
- `CLAUDE_CODE_DISABLE_NONESSENTIAL_TRAFFIC` is not set.
- The value is a whole number in plain digits between `60000` (one minute) and `10800000` (three hours). Unset or out of range means no checks.

**Does `CLAUDE_CODE_RETRY_WATCHDOG_MAX_WAIT_MS` work by itself?**
It applies when `CLAUDE_CODE_RETRY_WATCHDOG` is set, on v2.1.295 or later. A value of `1800000` gives each API request 30 minutes to wait out `429` and `529` capacity errors before the next one ends it. Unset, the wait is unlimited.